**Need a checklist: self-supplied server cert, tunnel value already edited, nothing deployed yet. What's the sequence?**

For a Claude Enterprise MCP tunnel that uses your own server certificate, deploy the corrected domain or ID in four steps, in this order:

1. Check the certificate against the correct domain.
2. If a check fails, renew the certificate for that domain.
3. On Docker Compose, correct `.env` on each added host that has a wrong value, and store a connect token there if the ID is new.
4. Apply the change in the cluster or, on Docker Compose, on each host whose `.env` or token changed, one at a time.

The setup component doesn't run on this path. Finish by testing the tunnel with a tool call. On a research preview tunnel, the sequence applies only from release 3.0.0.